**"No" for Legacy ZDR or EFS ZDR**

"No" in the ZDR column of the Claude API feature eligibility tables means that a feature is not eligible for legacy zero data retention (Legacy ZDR) or Enterprise Frontier Safeguards ZDR (EFS ZDR, in beta). Don't rely on the API to block such a feature. Unless the Details column says otherwise, any data it handles falls outside the arrangement and follows the feature's documented retention policy. The Files API is an example: files remain until explicitly deleted or until their configured expiration.